A creator who needs a caption for an Instagram Reel, along with relevant discovery context and one next action, can find a skill for that job in Instagram Reels Skills - Automations.app, a plugin in the Claude marketplace. Its listing specifies authentic captions and a single feasible action that matches the actual video. The skill that does this drafting is named reels-caption-cta.